To bring an AI agent toward the least access its task needs, Anthropic suggests beginning with narrow permissions, reading the log of what was allowed and blocked, and having Claude help tighten the rules. After that, mathematical proof confirms what the agent is able to reach given the team's own rules. The proof comes from the policy prover, which, like the log, is part of NVIDIA OpenShell.